Years ago, the developer of a library-catalog tool wrote a small loop that resends any call that times out. Today the tool's main path hands declined Claude API requests to another model, yet the resent calls sometimes come back refused with no second model involved.

Fallback, the retry of a refused request on another model, doesn't automatically reach every request an application sends. A retry handler like this loop can send a request without it, and so can a background worker or a subagent. The client-side fallback middleware has a further limit: it handles only calls to the beta Messages methods.

The developer should trace each code path that calls Claude, confirm that it sends the request with fallback, and, where the middleware is used, confirm that the call goes to a beta Messages method.